**Hi, first week with the Zoom Video SDK on Windows. I'd like to feed my own audio in through a virtual microphone. What do I implement, and how does the audio actually get sent?**

Implement `IZoomVideoSDKVirtualAudioMic`, the virtual microphone interface. The Windows API reference in the partner-built Zoom plugin (anthropics/knowledge-work-plugins) lists four callbacks for it: `onMicInitialize`, which passes you an `IZoomVideoSDKAudioSender*`, followed by `onMicStartSend()`, `onMicStopSend()` and `onMicUninitialized()`. You send audio by calling `Send` on that sender with a data pointer, a data length and a sample rate. The call returns a `ZoomVideoSDKErrors` value.

```cpp
class IZoomVideoSDKVirtualAudioMic {
public:
    virtual void onMicInitialize(IZoomVideoSDKAudioSender* sender) = 0;
    virtual void onMicStartSend() = 0;
    virtual void onMicStopSend() = 0;
    virtual void onMicUninitialized() = 0;
};

class IZoomVideoSDKAudioSender {
public:
    virtual ZoomVideoSDKErrors Send(char* data,
                                   unsigned int dataLength,
                                   int sampleRate) = 0;
};
```